**Getting a capped Managed Agents session moving again**

An agent halfway through a long task can pause once its session hits the cost cap. In Claude Managed Agents (beta), the paused work picks up automatically as soon as the session's budget is updated, and two updates have that effect. One sets a different cap through `max_list_cost`, counted in cents ("500" equals $5). The other drops the cap entirely by sending `"budget": null`, a one-way change. Both are available on a session that was created with a budget.